Two questions about Notion show where tool calls begin. Asked "what's in my Projects database?" with a Notion server connected, `claude-opus-5-6` uses the server's tool. Asked "how do Notion databases work?", it responds without one, because that is general knowledge about the service. The distinction applies to Model Context Protocol (MCP) servers attached to a Messages API request through Claude Platform's MCP connector, which is in beta.